Elena's materials for the order-to-cash audit file are scattered: notes on her desktop, last year's write-up in her downloads, the spreadsheet template and screenshots elsewhere. She wants Claude to see all of it and put the finished documents where she can find them.

In Claude Cowork, a working folder does this. Elena drags the walkthrough notes, the prior-year narrative, the risk and control matrix (RCM) template and the system screenshots into one folder on her machine:

```
Controls / Order-to-Cash
  walkthrough-notes-OTC.docx
  RCM-template.xlsx
  prior-year-narrative-OTC.pdf
  system-screenshots/
```

She then gives Claude access to that folder in the Claude desktop app. Claude reads its inputs from the folder and writes the SOX process narrative, the matrix and the flowchart back to the same place.